**`cloud` vs `self_hosted` in Claude Managed Agents: what changes for the prebuilt tools?**

Only the location of the file and bash tools changes. In a `cloud` environment, Anthropic runs the prebuilt tools of `agent_toolset_20260401` on the session's container. In a `self_hosted` environment, your own worker supplies and runs the file and bash tools, so a `grep` or `edit` call is your worker's job.

The two web tools are the exception. `web_search` and `web_fetch` run on Anthropic's servers in both environment types, so self-hosting does not move them onto your worker.

| Tools | `cloud` | `self_hosted` |
|---|---|---|
| File and bash tools | Anthropic, on the session's container | Your worker |
| `web_search`, `web_fetch` | Anthropic's servers | Anthropic's servers |